After keying her warehouse table on the friendly connector label, a developer at a university sees two problems: many rows have no label at all, and two rows collide on the same one. Her data comes from the Claude API's Get Connector Usage endpoint (`GET /v1/organizations/analytics/connectors`), which serves Claude Enterprise organizations and needs an API key with the `read:analytics` scope.

Both symptoms follow from how `connector_display_name` works. It is null in three cases: `connector_name` is already a readable name, the opaque connector id cannot be resolved to one of the organization's connectors, or display-name resolution is not enabled for the organization. Display names are also not unique. In addition, the same connector's claude.ai usage can appear in a separate row that has a readable `connector_name`. The fix is to key the table on `connector_name`, the row's stable key, and keep `connector_display_name` as an optional label.